**Watching one answer improve across four stages**

Asking an agent the identical question four times, with more capability each time, makes the effect of each SDK primitive visible in a way that four unrelated toy demos would not. The Claude Agent SDK workshop for Python applies this idea to a company briefing task. One agent has three on/off switches, and the attendee changes a single switch, runs the agent again and compares the result. This exercise is the guided demo, found in `01-guided-demo/` of `anthropics/agent-sdk-workshop`.